Four KMS actions are what the service principal `aws-external-anthropic.amazonaws.com` receives from the sample key policy for a customer-managed encryption key (CMEK) on Claude Platform on AWS. Three of them share the statement `AllowClaudePlatformOnAWSCrypto`:

```json
"Action": ["kms:Encrypt", "kms:Decrypt", "kms:GenerateDataKey"]
```

The fourth, `kms:DescribeKey`, is allowed by `AllowClaudePlatformOnAWSDescribe`, and each of those two statements needs its `aws:SourceArn` condition. Full `kms:*` access goes to `arn:aws:iam::<AWS_ACCOUNT_ID>:root`, where the placeholder is the ID of the AWS account hosting the organization. In this `"Version": "2012-10-17"` policy, that remaining Allow statement is called `AccountRootAdmin`.